Data handling, controls and audit trail are three topics on which Anthropic promises practical answers to finance teams looking at a Claude Cowork rollout. Anthropic also expects a company's Controller and its IT team to bring rollout questions of their own about Cowork. All of these are addressed in an on-demand session with Anthropic speakers Tim Ross and Lisa To, the webinar "How finance teams use Claude Cowork".